**Two vendors are involved in our Claude setup. How many support contacts should go on the team wiki?** *We just finished setting up Claude Models on Google Cloud (Anthropic managed), and I'm filling in the "who to call" box.*

List two, because this offering splits support between the companies.

| Contact | Handles | Link |
|---|---|---|
| Anthropic Support | Claude itself, including models, API errors, and rate limits | https://support.claude.com/en/articles/9015913-how-to-get-support |
| Google Cloud Support | Your Google Cloud account, access, and billing | https://cloud.google.com/support |

The division matches how the product is built: Anthropic runs the Claude API, and Google Cloud handles access and billing for the project through which you reach it. A teammate with a problem picks the row whose topic matches.